Anthropic's `single-agent-loop` skill, in the single-agent-loop-kit repository, gives Claude three rules about working in a team's codebase. It uses what the team already has, meaning their evals, their runner and their idioms, and does not bring in a framework. Every verdict cites evidence, either a file and line or a number from the traces, and Claude says when something is inferred. An agent run by another company or sitting behind another team's endpoint is flagged, not edited, because the team does not own it.